On a host in a piano-tuning business's office, a customer-visit MCP server runs alongside a Claude Enterprise MCP tunnel installed with Docker Compose. The office's outbound traffic now passes through a forward proxy, and the part-time developer wants one quick command showing whether Anthropic still lets the stack in.

The answer is in the log of the tunnel client, the component that connects to Anthropic. Change to the deployment directory, then run:

```bash
docker compose logs tunnel-client | grep -E "relay authenticated|at capacity"
```

Lines with `relay authenticated` show that Anthropic accepted the connect token, and they should list the developer's route names. There should be no `at capacity` line. If the output looks different, the "Check the connection" troubleshooting cases apply. After the log search, the developer tests the tunnel with a tool call.